**gcloud command to get a service account's numeric ID? Need it for a Claude API federation rule.**

Describe the service account and print only its `uniqueId` field, swapping in your own account's email:

```bash
gcloud iam service-accounts describe inference-worker@my-project.iam.gserviceaccount.com --format='value(uniqueId)'
```

The output is the Google service account's numeric unique ID, which is the value that appears as the `sub` claim in its Google-signed identity tokens. In the Workload Identity Federation rule that you create with Anthropic, put the full number in `claims.sub` inside the `match` block. Add the account's address as `claims.email` next to it, since the rule should match on both. Google never reuses this ID.